An IT administrator at a publishing house keeps a spreadsheet that matches cryptic IDs such as `ekey_01SDCCSbTxrXDpWc1phhtcfK` to notes like "production, US". The sheet goes stale whenever a colleague registers another encryption key with the Anthropic organization and forgets to add a row.

The label can live on the config itself. Create External Key, the beta Claude API endpoint `POST /v1/organizations/external_keys`, takes an optional `display_name`: a human-friendly name with a minimum length of 1 and a maximum length of 255 characters. An empty string falls below the minimum. She adds one line to the request body, next to `provider_config`:

```json
"display_name": "prod-us-key"
```

The external key config that comes back carries the name in its own `display_name` field. When no name was set, that field is null, so any script of hers that prints the names should handle a null value.